**Q: Is Claude Haiku 5.5 a current model, or has something already replaced it? When did it come out?**

Claude Haiku 5.5 is current. Its lifecycle status is Active (latest), and it was released on October 7, 2026. On the Claude API, its model ID is `claude-haiku-5-5`.

Haiku 5.5 is built for high-volume, latency-sensitive work such as classification, routing, extraction, and subagent tasks. If you track lifecycle status across several models, Anthropic's Model deprecations page lists the status and retirement commitments for every Claude model.